No tool fees appear in the $1.11 USD that Claude Sonnet 5.5 at `high` effort spent per research task, nor in Claude Opus 5.5's $1.61 USD at `medium`, nor in Claude Fable 5.1's $3.55 USD, $4.44 USD, and $5.69 USD at `low`, `medium`, and `high`. The harness supplied search and fetch at no charge, so each amount reflects only the model's own tokens at list prices. Anthropic measured these costs over all 50 tasks of its DeepResearch Bench II subset on November 3, 2026.